**Comparing the English and Japanese descriptions of the freee plugin for Claude**

The Claude marketplace listing for the freee plugin describes it twice, once in Japanese and once in English. The two descriptions are not translations of each other, and they differ in what they name and emphasize.

| | English description | Japanese description |
|---|---|---|
| Products named | Accounting, HR, Invoicing, Sales, Project Management | freee会計, 人事労務, 請求書, 工数管理, 販売, IT管理, サイン |
| How the list is framed | As freee's "full product suite" | As examples of the various freee products that can be connected |
| What users can do | Draft journal entries, automate data registration, get instant analysis of business data | Complete freee operations just by talking to Claude, view data in the form they want, get advice |

The English version is the more task-specific of the two. It pairs each of its five products with one example. Financial reports can be generated in freee Accounting, and complex payroll allowances can be calculated in freee HR. Estimates kept in spreadsheets can be imported into freee Invoicing. Client margins can be computed in freee Sales, and work hours can be logged in freee Project Management. All of these, it says, are done "by simply describing what you need," and it frames the result as back-office work turned into conversation.

The Japanese version gives no product-by-product examples. It names seven products rather than five, invites users to register and analyze data, and is the only one of the two to mention advice.